To get a demo running by Friday, a developer at a coffee roaster gave the broadest Claude role to the process that executes a roast-log agent's commands. It works, and now she wants to know the smaller grant that would also work. The company is on Claude Models on Google Cloud (Anthropic managed).

The process is a worker for a Claude Managed Agents (beta) `self_hosted` environment. On this platform it is custom-written, calls the Environments Work endpoints and authenticates with Google Cloud credentials. What it needs is `roles/claude.user` on the project. Her shortcut, `roles/claude.admin`, also works but adds organization-level access that the worker doesn't require. Switching to `roles/claude.user` removes that extra access, yet it doesn't confine the worker to a single workspace: the role covers every workspace in the project.